Before the MCP server that carries Discord messages to Claude Code can run, the machine needs the software the server runs on. One shell command installs it:

```sh
curl -fsSL https://bun.sh/install | bash
```

What this command installs is Bun, available from bun.sh, which Anthropic's Discord plugin for Claude Code names as its prerequisite.